Quantium, a data analytics and AI consulting company, found that Claude made creating training materials much faster, according to Anthropic's case study. The example it gives is a new leadership program, for which Quantium's team used AI to help plan the curriculum and create content. Development time fell from 64 days to 32 days, and high quality standards were maintained.